Before a landing page is chosen or content is briefed, the intent behind a keyword can be classified with a skill from Keyword Research Skills, the Claude marketplace plugin by Automations.app. The classification uses evidence from search engine results pages (SERPs), mixed-intent flags and page-format recommendations. The listing gives this skill the name `keyword-intent`.